LAB-Bench is the benchmark that FutureHouse, a research automation nonprofit, used to evaluate numerous AI models for its scientific agents. After that evaluation, FutureHouse selected Claude. According to Anthropic's case study, it cited three capabilities that scientific applications demand: recognizing uncertainty, contextual understanding, and transparent reasoning. Claude 3.7 is the version that the case study names, in a remark about orchestration.